**Caching a system prompt on the Claude API**

A long system prompt that repeats across Claude API calls can be cached so the same prefix is not processed again each time. The Claude Cookbook's latency notebook changes the shape of the `system` parameter for this: the plain string becomes a one-item list with a text block, and that block marks the end of the system prompt as a cache breakpoint. The marker is the `cache_control` key with the value `{"type": "ephemeral"}`. In Python, with `system_text` holding the prompt and `request` the request parameters:

```python
request["system"] = [
    {"type": "text", "text": system_text, "cache_control": {"type": "ephemeral"}}
]
```